A freelancer building a browser extension that explains error messages is choosing a Claude model on Amazon Bedrock. Two unfamiliar names catch his eye, `anthropic.claude-mythos-5-2` and `anthropic.claude-mythos-5-1`, and he considers adding them to the extension's settings menu next to the others.

These are Claude Mythos 5.2 and Claude Mythos 5.1, both marked limited availability. On Bedrock, the Claude Mythos models are available only to organizations verified through Anthropic's verification programs, such as the Cyber Verification Program. Knowing the ID isn't enough without that verification.

An unverified developer picks a model that carries no such mark, for example Claude Sonnet 5.5 through `global.anthropic.claude-sonnet-5-5`. A verified organization calls Mythos with an inference profile ID, meaning a routing prefix plus the base ID: Claude Mythos 5.2 takes `global`, `us` or `eu`, and Claude Mythos 5.1 takes `global` or `us`.